**Q: I'm nervous about handing an agent my files. How much say do I get over what Claude Science does?**

You approve both the plan and the access. Claude Science drafts each task as a step-by-step plan and waits for your approval before executing. The plan then stays visible as a checklist, and you can edit it or scope it down while work runs.

Whenever an agent needs to reach a new website, open a folder or run code, the same approval card appears. It offers three choices: allow it once, for this project, or always. Those decisions aren't final, because every one of them can be reviewed or revoked from a single permissions screen.